`model_usage` (per-model usage) and `total_cost_usd` on the Python Agent SDK's `ResultMessage` are cumulative across turns in streaming input mode. Each new result already includes the earlier turns, so read the latest result rather than summing across results. Resuming adds to the picture: a call that resumes a session also counts the totals restored from that session's earlier calls.